Two FHIR R4 resources, Patient and Medication, can be valid with no required fields, while MedicationRequest demands four: `status`, `intent`, `medication[x]` and `subject`. Between these, a Bundle needs just `type` and a Condition needs just `subject` (its `code` and `clinicalStatus` may be left out). An Observation must carry `status` and `code`, and an Encounter must carry `status` and `class`. This breakdown appears in the quick reference of the fhir-developer-skill, part of Anthropic's Claude for Healthcare plugin in anthropics/healthcare.